Writing unit tests for a translation agency's internal tooling, a developer prints the old-format and new-format JSON for one record of Anthropic's access, sees identical text, and decides to compute a single hash.

Two hashes are needed. In the Access Transparency transparency log (beta, Compliance API), a leaf entry is a version byte plus canonical JSON. For an event with no optional field, the `0x01` and `0x02` entries share the same JSON and differ in the first byte alone, and that byte changes the leaf hash. In Python:

```python
entry_v1 = b"\x01" + canonical_bytes
entry_v2 = b"\x02" + canonical_bytes
```

The verifier builds both, and the event passes if its inclusion proof, the evidence that a leaf is in the log, matches either hash. An event that the Activity Feed serves with a string `user_profile_id` is different: only the `0x02` entry is rebuilt, because version `0x01` has no such field.